Anthropic's weekly-report scenario, published on September 16, 2026, is an illustration of the unified Claude that merges Cowork and chat. A user asks for a pipeline report plus five slides for a leadership meeting, then checks progress from a phone on the way to the office. The doc and slides come from the same conversation, so they match. The user leaves a comment for Claude on a slide and can schedule the task for every Monday, after which Claude starts the report without being asked.